A controller at a fast-growing software company spends the first stretch of every month finishing the previous month's books, and she wants to know whether any accounting vendor is using AI on that problem for companies like hers. One example is Campfire, a modern accounting software provider for high-growth tech companies. Campfire uses Claude, Anthropic's AI model, to automate complex accounting tasks and to reduce monthly close times, the close being the work of finalizing a month's books.

Anthropic's customer case study, titled "Campfire accelerates accounting with Claude," gives the company's profile in a few lines. The industry is listed as financial services, the company size as small, and the location as North America. The Anthropic product that Campfire uses is the Claude Platform.